Claude Tag read-only mode refuses some manual changes that the Claude Tag API (beta, Claude Enterprise organizations only) can't make either. Disconnecting a Slack workspace is one example. For such a change, an organization owner has to turn the mode off first. From that point the mode refuses nothing, and it stays that way until an owner turns it back on.